A gastroenterologist sees colleagues in the heart clinic getting lists of overlooked patients and assumes the approach has nothing to offer her specialty. Dr. Peter McCaffrey of the University of Texas Medical Branch (UTMB) disagrees. Speaking of Qualified Health's screening platform, built with Claude Sonnet 4.5, he said: "We started in cardiology, but this isn't just a cardiology tool."

His reasoning is that the problem repeats across medicine: "there's a patient in GI with early cirrhosis, there's someone in vascular with an aneurysm that's never been flagged." The information is already in the record, he said, but there has been no scalable way to surface it. He also set a limit on the AI's role: "The need isn't for AI to make medical decisions; instead, the need is to bring buried issues to the foreground so that clinicians can make medical decisions."